**When an earlier Code approval is ignored, and when none is needed**

A user may have clicked **Always allow** for a local Microsoft 365 connector write tool and still find that it has no effect in one place: the run of a scheduled task in Claude Desktop's Code tab, where any approval lasts for that single run. Write calls that happen without any prompt at all point to a different setting, such as bypass permissions mode in a Code session. That mode skips prompts for every write tool outside the eleven exceptions (eight send tools, `outlook_delete_event`, `outlook_respond_to_event`, `outlook_set_vacation`). Both behaviors apply from version 20.12914.0.